The Taplio plugin for Claude, which handles LinkedIn content through conversation, provides 19 tools in total. Beyond its eight draft tools and five media tools, it has these six:

```
get_analytics_overview
get_post_analytics
get_post
list_posts
get_me
search_inspiration
```

Two of the six are named for analytics and two for posts, while `get_me` and `search_inspiration` complete the group.